`computer-use`, the built-in MCP server that lets Claude control apps on macOS from the Claude Code CLI, can be missing from `/mcp` for a Team or Enterprise user. Computer use is in public beta on those plans and needs an Owner to turn it on. Ask an Owner to confirm that you have access, then start a new session. Should the server still be absent, start another session.